Tomasz is finishing a booking assistant for a driving school. To keep his last request short, he plans to send Claude only the newest message, the one holding his function's output, and drop everything else.

That request would be incomplete. In tool use with Claude on Amazon Bedrock, the final call after running tools needs two things. One is the complete message history in the order user → assistant → user: the question, Claude's tool request, and the tool results. The other is the original tool schemas, which tell Claude what each tool does. The Python example in Claude Academy's Amazon Bedrock course passes both through its `chat` helper:

```python
text, parts = chat(messages, tools=[get_current_datetime_schema])
```

`messages` holds the full history, and `tools` holds the original schema. Tomasz keeps both in his last call and substitutes his own tool's schema.